Some Claude API harness behaviors that invalidate reasoning on Claude Fable 5.2 and other preserved-thinking models offer no recipe to apply; they keep costing on every conversation that reaches them, and ending the behavior is the sole remedy. Preserved thinking means a `thinking` block's `signature` records the `system` prompt, `tools` and messages that came before it. Alongside pruning history to save cost, two causes sit in this no-workaround group, Tier 4: the unrecorded strip-and-retry and the missing predecessor.